"Application-driven" describes how resources are meant to be used in the Model Context Protocol (MCP) 2026-07-28 specification. Resources are data, such as files or database schemas, that servers share as context for language models. The host application decides how to incorporate that context based on its own needs. It could present resources in a tree or list view for explicit selection, offer search and filtering, or include them automatically using heuristics or the AI model's selection. The protocol mandates no particular user interaction model.